When exactly is it too late? A comic-book lettering studio is rolling its database back to Friday's copy, and the agents produced page layouts all weekend that nobody has saved yet.

In a database restore of self-hosted Claude Managed Agents, the deadline is the step that starts the sandboxes. That step permanently deletes the `/workspace` files of every session created since the backup. Having idle cleanup turned off doesn't prevent it.

Before that step, save each session's `/workspace` files to a `.tar` file and check with `tar -tf` that the expected files are listed. On Docker Compose, this command lists the sessions' volumes, each named `<project>-ws-<session-id>`:

```bash
docker volume ls --filter label=cma-server.workspace=true
```

An agent wrote those files, so treat them as untrusted: unpack them in an empty directory and don't run `git` there.